**Five people asked for the same connector in claude.ai, but the connector requests list shows a single row. Did four get lost?**

No, the list is grouped by connector. In the Admin API's Connectors API, `GET /v1/organizations/connector_requests` returns one entry for every connector that current members asked for, and `GET /v1/organizations/connector_requests/{directory_connector_id}` fetches one such entry. An entry gives the status (`pending`, `approved`, or `denied`) and who decided.

To see the individual asks, call `GET /v1/organizations/connector_requests/{directory_connector_id}/requesters`, which has an entry for each time a current member asked. Fill the placeholder with the request's `directory_connector.id`. These endpoints are in beta for Claude Enterprise, aren't available with HIPAA readiness enabled, and need the `anthropic-beta: ce-connectors-2026-09-16` header.